**Q: I assume the lessons in Anthropic's prompt evaluations course are standalone, so I can jump straight to whichever one interests me. Correct?**

Not quite. The lessons are cumulative: Anthropic says that each of the nine builds on key concepts taught in the ones before it. For that reason it recommends that you start from the beginning, with the first lesson, "Evaluations 101". If you open a later lesson such as "Custom graders with promptfoo" first, it will rest on ideas introduced earlier in the course. Starting at lesson 1 is Anthropic's recommendation. The course is in the `prompt_evaluations` folder of the anthropics/courses GitHub repository, where its README lists the lessons in numbered order.